Suppose a single Linux or macOS machine has an AWS profile that new Claude Desktop SSH sessions on Amazon Bedrock shouldn't sign in with. The per-host fix is to have Claude Desktop refuse new SSH sessions and connections under that machine's name. An administrator does this by excluding the name from `sshHostAllowlist`, checking both the listed names and the wildcards, since the name must fall outside those too. An engine already running on the machine may continue until its processes are stopped.